**Nested skill loading with the Bash sandbox on**

Nested skill loading refers to Claude Code loading skills from `.claude/skills` folders that sit below the starting folder. Claude Code 2.1.319 (November 6, 2026) restricted it for sessions with the Bash sandbox on. Under the sandbox, skills in such a lower folder load only if Claude Code is started there or the user runs `/cd` to move there.